Two inference providers call for extra setup to use risk detection, which reviews agent sessions for risky acts in self-hosted Claude Managed Agents. On Microsoft Foundry, compare your deployment's name with the model ID, and map the model ID when they aren't the same. On Claude Models on Google Cloud (Google managed), `publishers/anthropic/models/claude-haiku-5-5:structured_outputs` must be allowed, and the place to allow it is the organization policy `constraints/vertexai.allowedPartnerModelFeatures`.